**Q: The sign-in proxy in front of our self-hosted Agent Proxy adds `X-Forwarded-User` to requests. What should I do about that header?**

List it in `SELF_HOSTED_AGENT_PROXY_STRIP_HEADERS`. This environment variable for Claude Code's self-hosted Agent Proxy holds comma-separated names of additional request headers that the proxy removes before it forwards a request. It has no default. Whenever a sign-in proxy or load balancer in front of the Agent Proxy adds headers that identify a user, those headers belong in this list.

A name ending in `*` names a prefix, which covers a family of headers in one entry. In this example, `X-Auth-*` stands in for whatever prefix your sign-in proxy uses:

```bash
export SELF_HOSTED_AGENT_PROXY_STRIP_HEADERS='X-Forwarded-User,X-Auth-*'
```